A cost-lever shortlist for a Claude API project has three required features: levers ranked by savings ceiling (the most each could save), profile evidence behind every number, and a statement of where the list stops. It also carries a label saying that the ranking is not the order of application. Changes are applied in a separate sequence that begins with free wins such as prompt caching and ends with tradeoffs such as effort and model choice.